Lift operators at a ski resort read a morning trail report that an agent compiles, and the developer wants the Python script to exit once there is nothing left to wait for. The script currently runs on a guessed ten-minute timer.

Claude Managed Agents reports a session's state in its event stream, and two status events can replace the timer. `session.status_terminated` is unconditional: leave the loop. `session.status_idle` needs a second look at `event.stop_reason.type`. The value `"requires_action"` means that the session is waiting on the client, so the script keeps streaming. Any other value ends the loop.

```python
with client.beta.sessions.events.stream(session_id=session.id) as stream:
    for event in stream:
        if event.type == "session.status_idle":
            if event.stop_reason.type != "requires_action":
                break
        elif event.type == "session.status_terminated":
            break
```

A stream can also fail or close before either status arrives, in which case the script reconnects.